**Q: Our token forecasts came from a year of Claude Sonnet 4.5 logs. Do they still hold on Claude Sonnet 5.6?**

Don't count on them. Anyone moving from Claude Sonnet 4.6, Claude Sonnet 4.5, Claude Sonnet 4, or Claude Haiku 4.5 should budget for more text tokens and more image tokens on Claude Sonnet 5.6. Against Claude Sonnet 4.5, the price per token is lower, but the same text produces about 30 percent more tokens. If you have code that rescales image coordinates, update it as part of the same move.

To get real numbers, compare token usage on a few whole requests. That comparison is a checklist step for every starting model, including Claude Sonnet 5.5, Claude Sonnet 5, and Claude Haiku 5.5.